A freelance developer named Tomás has been hired to add live video sessions to a yoga studio's Android app. He is about to download Zoom's kit and wonders what he should find inside the archive, and whether there is example code to read.

The Zoom plugin for Claude, a partner-built plugin in the anthropics/knowledge-work-plugins repository on GitHub, lists the contents in its Android versioning reference. According to that reference, the Zoom Video SDK for Android 2.5.0 package, shipped as `zoom-video-sdk-android-2.5.0.zip`, includes `mobilertc.aar` and sample modules.

After unzipping, Tomás should therefore look for two things: the file called `mobilertc.aar` and the sample modules that come with it. The listing describes the 2.5.0 package, internal version `v2.5.0 (37500)`, so it is evidence about that release specifically.